# Preflight list: a second Claude Enterprise MCP tunnel install on Docker Compose

An MCP tunnel in Claude Enterprise is served by a tunnel stack that an engineer deploys on a Linux host with Docker Compose 2.24 or later. These checks cover the case where a tunnel or a stack already exists.

**1. Is the directory name taken?** A host that already runs a tunnel stack from a directory called `mcp-tunnel` needs a different install name for the new one. Reusing the name replaces the running stack's containers, and its files can be overwritten. When the name is free, create the directory as usual:

```bash
mkdir -p mcp-tunnel/config && cd mcp-tunnel
sudo install -d -m 0700 -o 65532 -g 65532 data
```

**2. Does `.env` hold all four variables?**

```bash
TUNNEL_ID=tnl_01...
TUNNEL_DOMAIN=abc123.tunnel.anthropic.com
PROXY_IMAGE=us-docker.pkg.dev/anthropic-public-registry/images/tunnel-gateway@<gateway-digest>
TUNNEL_CLIENT_IMAGE=us-docker.pkg.dev/anthropic-public-registry/images/tunnel-client@<client-digest>
```

Another install of an existing tunnel repeats that tunnel's ID and domain. If the release was copied to a private registry, `PROXY_IMAGE` and `TUNNEL_CLIENT_IMAGE` carry the addresses of the copies.

**3. Has an Owner seen the ID and domain?** The setup component, which is the part of the stack that can create the certificates, has no way to detect a wrong domain. Send both values to an Owner, who compares them with the tunnel's page in claude.ai. A Helm install gets the same check against `values.yaml`.

**4. Do the files meet your own rules?** Anthropic's Compose files are a reference deployment. Adapting them to the organization's security requirements is the deploying engineer's responsibility.